**I want a checkbox in my UI for orchestration mode. If people click it nervously a few times, does each click cost a request or clutter the conversation?**

Clicks are free. `ModeAgent.set_mode()` in Anthropic's Python orchestration mode example never calls the Claude API; it changes flags that are read at the next user turn:

```python
if mode_on == self.mode_on:
    return
if not mode_on:
    if self._mode_announced:
        self._exit_pending = True
else:
    self._exit_pending = False
self.mode_on = mode_on
```

Unchecking the box before the mode was ever announced queues no `MODE_EXIT` notice. Unchecking and rechecking an announced mode between two turns clears the pending exit, so the model is never told that the mode was off. Notices travel as mid-conversation system messages, which only supported models and platforms accept.